An architecture firm's CAD assistant defines a tool for each drawing operation, and its Java developer maintains a keyword table that guesses which of them to send to Claude. The table needs editing whenever a tool is added.

Tool search on the Claude API addresses this need for finding the relevant tool, and it is a non-beta feature. In the Anthropic Java SDK the class is `ToolSearchToolRegex20251119`, imported from `com.anthropic.models.messages`. Its builder is given an explicit type constant, taken from the nested `Type` of the same class, before `build()` is called:

```java
.addTool(ToolSearchToolRegex20251119.builder()
    .type(ToolSearchToolRegex20251119.Type.TOOL_SEARCH_TOOL_REGEX_20251119)
    .build())
```

The date 20251119 appears in both the class name and the constant `TOOL_SEARCH_TOOL_REGEX_20251119`. The finished request is sent with `client.messages()`, using the non-beta `MessageCreateParams`.